A debugging dashboard for a car-rental chatbot prints the full `messages` array of each request. A new teammate sees an old one-reply instruction about a holiday surcharge still listed there and files a bug, assuming Claude keeps reading it.

Being in the array and reaching the model are different things for turn-scoped system messages, a beta feature of the Claude Messages API enabled by the `mid-conversation-system-clear-at-2026-08-21` header. Two terms describe the states. A message **renders** when the model receives its text. A message is **cleared** when it remains in `messages` but the model no longer receives its text.

A `role: "system"` message with `clear_at: "next_user_message"` renders only while no user message comes after it, and is cleared once one does. The dashboard can label each entry by that rule. The surcharge note is cleared, costs no input tokens, and should keep being resent unchanged.